Priya looks after a GKE cluster that runs agent sandboxes for her company's support tooling. After a cluster upgrade she missed, her routine chart upgrade fails with an error about an unknown kind, and she suspects a corrupt download.

The download is fine. She runs Claude Managed Agents self-hosted sandboxes through the `cma-sandboxes` Helm chart, which depends on the Agent Sandbox API. GKE 1.37.2-gke.1325000 removes the `v1alpha1` version of that API. When the removal happens before the Helm release has moved to `v1beta1`, two signs appear together. First, this command shows `v1beta1` alone:

```sh
kubectl api-versions | grep agents.x-k8s.io
```

Second, `helm upgrade` stops with `no matches for kind "SandboxTemplate"`. With both signs present, Priya knows the normal migration step will not work and that the release needs the recovery reinstall instead.